**Worked example: a euro swap curve with `/analyze-swap-curve`**

Suppose an analyst using the LSEG Financial Analytics Plugin, a partner-built plugin in the anthropics/financial-services GitHub repository, types:

```
/analyze-swap-curve EUR ESTR
```

EUR fills the one required input, the currency. ESTR fills the optional reference rate index. The analyst gives no valuation date, so the default of today applies. Other currencies offered as examples are USD, GBP, CHF and JPY, and other example indices are SOFR, SONIA and TONA.

After finding the swap templates, Claude is instructed to call `ir_swap` in price mode at 2Y, 5Y, 7Y, 10Y, 20Y and 30Y. Each of these six tenors (maturities) yields a par swap rate and a DV01, the value change for a one-basis-point rate move.

Take the 10Y point. A call to `interest_rate_curve` for EUR, first list and then calculate, provides the government yield. A call to `inflation_curve` for EUR, first search and then calculate, provides the inflation breakeven. Two subtractions follow:

- The 10Y swap spread is the 10Y swap rate minus the 10Y government yield.
- The 10Y real swap rate is the 10Y nominal swap rate minus the 10Y inflation breakeven.

Both calculations are repeated at every other tenor.

Looking across the curve, Claude then computes the 2s10s slope, the 5s30s slope and the 2s5s10s butterfly, each named for the tenors in years that it involves. Current levels are set against historical norms to identify steepener, flattener, butterfly or swap spread trades.